Seeing the same token ID across many requests is normal for a gateway connected to Claude Tag through Federated agent access, and so is seeing fresh IDs frequently. Currently, and subject to change, Claude keeps presenting an identity token to a given gateway within a session until about five minutes pass (half its lifetime) or the gateway returns 401 for it, and busy sessions run several tokens in parallel. By contrast, Google Cloud and authorization servers encounter each token once per exchange. Replay detection at a gateway therefore should not be triggered by repeats of the `jti` claim.